**Getting a brief before a funder call**

Ahead of a conversation with a funder, Claude can put together a brief that draws on the nonprofit's own records and on public sources. It needs two pieces of information to begin: who will be on the call and what the user hopes to get from it. The brief may have gaps, so the user should ask what Claude was unable to find and look those details up beforehand. This task belongs to `/donor-and-funder-relations`, a Claude for Nonprofits skill in Claude Cowork.